Users of a read-it-later app paste links and get summaries. The developer wants to retire a home-made scraper and let Claude retrieve the pages, and she asks who ends up holding data about those visits.

The web fetch tool (`web_fetch` on the Claude Messages API) returns fetched web content in the API response. It is eligible for zero data retention (ZDR) but not for HIPAA readiness.

Version matters. `web_fetch_20260209` and later use dynamic filtering, which relies on code execution, so by default they are not eligible for Legacy ZDR or Enterprise Frontier Safeguards ZDR. This field on the tool switches dynamic filtering off:

```json
"allowed_callers": ["direct"]
```

The setting does not give the tool HIPAA eligibility. The sites being fetched are a separate party as well: website publishers might retain request data, such as fetched URLs and request metadata, according to their own policies.